**Decision guide: does the Azure SQL Developer plugin fit your project?**

Three questions help a developer judge whether this Microsoft plugin, found in the Claude plugin marketplace, matches the work at hand.

**Is your target the Azure SQL Database engine, run locally?** The plugin's agent skills are written for one product, also named Azure SQL Developer. The marketplace listing describes that product as "the Azure SQL Database engine running locally in a container." A project that runs this engine in a local container is the case that the skills address.

**Which container image do you want your agent to use?** With this plugin, the agent uses the real Private Preview image of Azure SQL Developer. The SQL Server image is the alternative that the listing names, and the skills direct the agent to the Private Preview image in its place. A developer who actually wants the SQL Server image is asking for something different from what the plugin teaches.

**Is your task among those that the plugin teaches?** According to the listing, an agent learns to run the engine and to connect to it. It also learns to migrate and to scaffold. The remaining tasks are building RAG (retrieval-augmented generation), wiring CI (continuous integration) and going local-to-cloud. For example, a developer who wants an agent to start the engine, connect to it and then wire CI is asking for three of the seven listed tasks.

When the engine, the image and the task all match, the project falls within what Microsoft's listing says the plugin covers.